**`access_via` on Claude Code Security compliance activities**

`access_via` is an optional field on some Claude Code Security activities in the Compliance API feed, `GET /v1/compliance/activities`. It records how the actor was authorized to make the change:

- `"owner"`: the scan project's owner
- `"member"`: an individually added member
- `"organization_share"`: the project is shared with the actor's organization
- `"organization_admin"`: an administrator of the organization's security scanning
- `"organization_capability"`: one of the organization's all-projects capabilities, such as "Manage all projects", which apply to every project in their workspace
- `"unspecified"`

Events that involved no project relationship, and events recorded before the field was introduced, omit it.